# Predict the result: six calls from federated tokens

Each row pairs a Workload Identity Federation token with a Claude API request. The token comes from a federation rule, and the rule's `oauth_scope` determines the endpoints it can call. Cover the last column and predict the outcome.

| # | Rule scope | Request | Outcome |
| --- | --- | --- | --- |
| 1 | `workspace:inference` | Count tokens for a Messages request | In scope |
| 2 | `workspace:inference` | Call the OpenAI-compatible chat endpoint | In scope |
| 3 | `workspace:inference` | Start a Managed Agents session | HTTP 403 |
| 4 | `workspace:manage_tunnels` | Rotate the tunnel token | In scope |
| 5 | `workspace:manage_tunnels` | Send a Messages request | HTTP 403 |
| 6 | `workspace:developer`, on an `admin` service account | List organization members | HTTP 403 |

**Rows 1 to 3.** The inference scope covers Messages (streaming and token counting included), Models, and the OpenAI-compatible chat endpoint in the rule's workspace. Managed Agents and their sessions, Files, and Skills call for `workspace:developer`, which spans all non-administrative endpoints in that workspace.

**Rows 4 and 5.** The tunnel scope grants the MCP tunnels API: creating, listing, getting, and archiving tunnels, registering and archiving CA certificates, and revealing and rotating the tunnel token. Messages is not on that list. A rule made from the Claude Console's create-tunnel modal window has this scope locked in.

**Row 6.** A service account's `organization_role` (`developer` or `admin`) limits which scopes a rule can grant, but it never lifts a token past the rule's scope. Effective permissions are the overlap of role and scope, which here means Claude API access in the rule's workspace. Organization members belong to the Admin API, and a request outside the token's scope returns HTTP 403.